"Claude Code in an Hour: A Developer's Intro", an Anthropic webinar available on demand, shows developers how to build a Claude Code setup that is persistent and project-aware from day one. It names three things that help with this: CLAUDE.md, smart prompting and structured workflows. Claude Code is the tool that lets developers delegate coding work, such as fixing bugs and running tests, from the terminal.